Deletion protection in the Anthropic Terraform provider (beta) starts out enabled, and `terraform destroy` stops with an error for as long as it stays on. Removing the resources that you created takes two steps. First, add this line to each resource block and run `terraform apply`:

```hcl
deletion_protection = false
```

Second, run `terraform destroy`. The apply comes before the destroy.